Active Exploration is the lifecycle status of the MCP Progressive Disclosure Working Group. Three retirement criteria apply to the group. One is that the problem space is resolved, with conventions established or the work absorbed into other working groups. Another is that participation is too low to maintain momentum. The third is a community consensus that grouping does not belong within the scope of the Model Context Protocol.